**Q: I'm mapping out what Claude can look at through the Trello connector. Which read tools does it expose, by exact name?**

The Trello connector for Claude lists eight read tools in its Claude marketplace listing:

```
trelloReadBoard
trelloReadCard
trelloReadChecklist
trelloReadInbox
trelloReadList
trelloReadMember
trelloReadPlanner
trelloReadWorkspace
```

Each name follows the same pattern: the prefix `trelloRead`, then the kind of Trello object it concerns. Going by those names, the read side covers boards, cards, checklists, the Inbox, lists, members, the Planner and workspaces. These eight are part of the connector's 15 tools; the other seven are `trelloSearch` and six write tools whose names begin with `trelloWrite`.